Sanjay's exporter stops after the first batch of messages in long sessions. His attempted fix decodes the odd-looking token at the end of the response to work out an offset, which is fragile.

The Compliance API endpoint `GET /v1/compliance/apps/sessions/local/{local_session_id}/messages` returns three top-level fields. `data` holds messages of type `compliance_local_session_message`, each with a `role` of `user` or `assistant`. `session` describes the local session they belong to. `next_page` is an opaque cursor prefixed `page_`, and it is null when there is no further page. Its format may change without notice, so Sanjay should never parse it. He passes the value back unchanged in the `page` query parameter and repeats until it is null:

```bash
curl "https://api.anthropic.com/v1/compliance/apps/sessions/local/$LOCAL_SESSION_ID/messages?page=$NEXT_PAGE" \
    -H 'anthropic-version: 2026-10-21' \
    -H "Authorization: Bearer $ANTHROPIC_COMPLIANCE_API_KEY"
```

Here `$NEXT_PAGE` holds the previous response's `next_page` value.